**Walking through every page of Code Artifacts**

Collecting all results from the Claude Compliance API's `GET /v1/compliance/apps/code/artifacts` takes repeated requests, since one page holds at most 100 Artifacts. When a response has `has_more: true`, it includes an opaque string such as `cGFnZV90b2tlbl9leGFtcGxlXzE3MzQ1Njc4OTA=`. Copy that string, unparsed, into the `page` query parameter of the following call. An empty `data` array is not a stopping signal; the loop ends only when no token comes back. In List Code Artifacts, the response field carrying that token is `next_page`.